After a merger, Andre's firm has two client-record systems and two portfolio platforms running side by side. He wants to know which one a review brief will rely on for a given family.

The `pre-meeting` skill in Anthropic's Claude for Financial Advisors plugin leaves that choice to him. When more than one connected tool could supply the same data for a household, it follows the Ask-Once, Then Route Convention in a fixed order:

1. Identify the household in one system.
2. Ask the advisor once which system is the book of record, the one to be relied on, in a single question naming the systems for every overlap.
3. Read only from the system the advisor named.

Andre gets one question covering both the CRMs and the portfolio platforms. Claude never reads the second system before he answers, and reads for data with no overlap go out as usual.